# Threat-model exercise: where secrets and data can travel from a session

Draw a Claude Managed Agents (beta) session in a `limited` cloud environment as a box, then follow each path across its edge. Two questions apply to every path: can a secret come in, and can data go out?

**Path 1: an outgoing request that uses a vault credential.** An environment variable credential gives sandbox code a placeholder. The true secret is added outside the model's direct reach, in HTTPS requests bound for hosts the credential allows. Set the credential's `networking` to `limited` with the exact hosts the key serves. The environment must separately allow those hosts. With `unrestricted` on the credential, every host the sandbox can reach becomes a possible recipient of the secret.

**Path 2: the response.** Nothing is redacted on the way back. A host that echoes request headers hands the secret to the sandbox, which is the reason to exclude such hosts, wildcards, and shared-hosting domains from the credential.

**Path 3: a token exchange.** If sandbox code presents a stored secret and receives a third-party token, that token is readable. Close this path by fetching the token in your application and vaulting it.

**Path 4: a `web_fetch` call.** The URL can carry data to the site it names. Restrict `allowed_domains` on the tool to required sites, and set a list on `web_search` too. Do this in every environment type, since `unrestricted` environments and self-hosted sandboxes put no limit on the web tools.

**Path 5: a host opened for the web tools.** In a `limited` environment, `allowed_hosts` caps both tools. A tool lacking its own list draws only from those hosts, and an empty list silences both. Adding a host so that a tool can read it also lets sandbox code connect to it.